**Q: My Anthropic telemetry destination still shows `timeout` in `last_error`, but `last_success_at` is newer than `last_error_at`. So a delivery has gone through since then and the error is just left over, yes?**

Yes. In the `anthropic_telemetry_destination` data source of Anthropic's Terraform provider, these fields sit under `delivery_health.traces`. `last_error` describes the most recent failed delivery and `last_error_at` gives its time. The two always change together, and a later successful delivery doesn't clear them. If `last_success_at`, the time of the most recent successful delivery, is later than `last_error_at`, a delivery has succeeded since that failure. Compare the two timestamps, because a non-null `last_error` alone doesn't show whether anything has succeeded since.